Two engineers at a travel agency disagree about which prompt is faster. One timed version A once in the morning and version B once after lunch, and the ranking flipped when they repeated it.

Claude API latency changes with service conditions, so single runs taken at different times compare poorly. The Claude Cookbook on latency optimization uses a Python function, `compare()`, that runs each request variant several times (3 by default), alternates between variants so that a change in load hits every one, and reports the median of each number. `variants` maps a label to a function with no arguments that returns a dict of numbers, such as seconds and token counts. Results may still not replicate from run to run.

```python
def compare(variants, repeats=3):
    runs = {label: [] for label in variants}
    for _ in range(repeats):
        for label, run in variants.items():
            runs[label].append(run())
    return {
        label: {k: statistics.median(r[k] for r in got) for k in got[0]}
        for label, got in runs.items()
    }
```